A model saved in an unsupported computer-aided design (CAD) format has to be exported as STEP from its CAD program before Claude can work on it; the STEP limit is 400 MB, and big files are slow. STEP, STL, 3MF, and OBJ files can be dropped onto an open design. Those four, plus DXF and SVG, can also be attached in a chat along with "Open this in a 3D Builds artifact." These import rules apply to Claude 3D Builds, in beta on Pro, Max, and Ultra plans.